**Briefing: where Qonto planned to take its Claude-based agents**

*Background.* Qonto, a financial institution serving solopreneurs, freelancers, new companies and small teams, runs two agents on Claude inside its app. The operator takes repetitive work such as transfers and invoices, and the analyst answers questions about past and present transactions. The plans below are those reported in the Claude customer case study on Qonto, and they describe intentions at that time.

*Next item.* Banking reconciliation was next on the roadmap. The case study ranks it among the most painful tasks for Qonto's customers.

*Medium-term ambition.* The longer aim changes who starts the conversation. Sophie Cornay, Business Unit Manager of Qonto's AI Lab, put it this way: "The next step is moving to proactivity. We start to pull the user when their attention is required, when there is an alert, versus having the user go into the app to perform tasks." Proactivity here means that Qonto brings the customer in at the moment they are needed. About going into the app to perform tasks, Cornay added: "This, we believe, at some point may disappear." She offered this as a belief about what may happen, without a date.

*Precondition for value.* Cornay holds that agents pay off only once people hand them work. "Users need to trust your agent," she said. "Otherwise they don't delegate, and the value is when they start delegating." At Qonto, any action with a financial or customer relationship impact requires user confirmation.